The Claude Code notice `Make this change again later: /home/user/.claude.json could not be updated, so it applies to this session only.` is printed on stderr. It reports that a change meant for `~/.claude.json` was not saved to that file. A sign-in and an answer to a trust prompt are two examples of such changes. The change holds for the current session only, so the remedy is to repeat it in a later session, for example by running `/login` again or answering the trust prompt once more.